**`DeletedMessageBatch` object**

`DeletedMessageBatch` is the object that the Claude API's Delete a Message Batch endpoint (`DELETE /v1/messages/batches/{message_batch_id}`) returns with HTTP status 200 when a deletion succeeds. It has three fields: `type`, `message_batch_id` and `id`. The last of these, `id`, is deprecated in favor of `message_batch_id`. A response body looks like this:

```json
{
  "id": "msgbatch_013Zva2CMHLNnXjNJJKqJ2EF",
  "message_batch_id": "msgbatch_013Zva2CMHLNnXjNJJKqJ2EF",
  "type": "message_batch_deleted"
}
```